`Image 1:`, `Image 2:` and similar short labels are `text` blocks placed directly ahead of each `image` block in a Claude API message. They give every picture a name that the prompt and follow-up turns can use. The `content` list alternates label and image, then ends with the question. In this Python SDK call, `image1_data` and `image2_data` hold base64-encoded PNGs:

```python
client = anthropic.Anthropic()
message = client.messages.create(
    model="claude-opus-5-6",
    max_tokens=1024,
    messages=[
        {
            "role": "user",
            "content": [
                {"type": "text", "text": "Image 1:"},
                {
                    "type": "image",
                    "source": {
                        "type": "base64",
                        "media_type": "image/png",
                        "data": image1_data,
                    },
                },
                {"type": "text", "text": "Image 2:"},
                {
                    "type": "image",
                    "source": {
                        "type": "base64",
                        "media_type": "image/png",
                        "data": image2_data,
                    },
                },
                {"type": "text", "text": "How are these images different?"},
            ],
        }
    ],
)
print(message)
```